A sailing-route planner on Claude Fable 5.2 manages its own history and is outgrowing it on multi-week passages. The developer wants to shorten chats in client code without triggering failures about replayed reasoning.

Under preserved thinking, the Claude API checks every `thinking` block that comes back against the conversation that produced it, and Claude Fable 5.2 is covered. Server-side compaction is preferred, but for client-side work the recommended shape is simple compaction. When the conversation grows too long, the planner summarizes it into one message and begins the next request with that summary plus the new user turn. No earlier turns and no earlier thinking are replayed.

This passes because the summary is a plain user message, which leaves no thinking block to fail. The planner should not compact while an assistant turn's `tool_use` is still waiting for its `tool_result`.